A community manager's bot forwards forum posts to an agent for triage. Posts that begin with a slash get handled as commands, and text like `@src/app` gets treated as a file reference. The developer has been escaping those characters with regular expressions.

The Claude Agent SDK for TypeScript offers an option that replaces the escaping. Version 0.3.280 added `verbatimPrompts`, which delivers prompts as written. With it, there is no `@path` expansion and no slash-command dispatch, and on current CLIs no ambient attachments go along with the prompt. It works with Claude Code 2.1.248 or later.

Setting `verbatimPrompts` in the bot's options lets a post such as "/clear is broken, see @src/app" reach Claude as literal text. Slash commands typed as prompts are not dispatched under this option either, so it suits sessions where prompts are content to be read.